**Q: How does a `/portfolio-status` report from the litigation-legal plugin end? Does Claude tell me what to do next?**

It ends with options, and the lawyer picks. The skill, in Anthropic's claude-for-legal repository, instructs Claude to close with a next-steps decision tree following the `## Outputs` section of the plugin's `CLAUDE.md`. Five default branches serve as the starting point: draft the X, escalate, get more facts, watch and wait, something else. Claude is told to customize them to what the rollup just produced, since the defaults are "a starting point, not a lock-in."

The template also has a closing advice slot of one or two sentences on what to look at first. It is used only if something truly stands out, not as boilerplate.